# How to find and recognize the Synapse plugin for Claude

A researcher who manages data with collaborators on Synapse.org, and who wants to know whether the Claude marketplace has a matching plugin, can check in four steps.

1. Open the listing at claude.com/marketplace/plugins/synapse. The address shows that the entry is filed under plugins in the Claude marketplace, and the title on the page is the single word Synapse.
2. Confirm what is being offered. The description identifies the plugin as the Synapse.org MCP server. An MCP (Model Context Protocol) server is software that links an AI model to an external service, and the service named here is Synapse.org.
3. Check the name of the organization. The server is by Sage Bionetworks, according to the listing, so that name should appear in the description under the title.
4. Compare the stated purpose with the task at hand. The listing says that the server is "for collaborative research data management".

When the title, the organization and the purpose all match, the "Add to Claude" link on the Synapse page is the next step, and it opens in a new tab.